Merge conflicts are a possible cost of hand-editing code in Anthropic's C# client library. A manual patch is kept from one generation of the code to the next, but it may conflict with changes that the generator makes. The situation arises because a generator writes most of the library. This caution appears under "Modifying/Adding code" in the CONTRIBUTING.md of anthropics/anthropic-sdk-csharp, the GitHub repository of the Anthropic SDK for C#.